Support for fine-grained tool streaming does not vary from one listed platform to another. This feature streams tool input from Claude without server-side buffering or JSON validation, and its Messages API status is Available for all models everywhere it is listed. That covers the Claude API; Amazon Bedrock, Amazon Bedrock (bedrock-runtime) and Claude Platform on AWS; Claude Models on Google Cloud in both Anthropic managed and Google managed forms; and Microsoft Foundry.